Chat search in older Claude mobile apps sends the typed terms in the request URL. The affected versions are Claude for iOS earlier than 1.260916 and Claude for Android earlier than 1.261123. For a Claude Enterprise organization with a customer-managed encryption key (CMEK), terms sent this way might be recorded in logs outside your key.